**Worked example: a flagged unlawful detainer date in Claude for Law School Clinics**

A clinic student using the legal-clinic plugin from Anthropic's claude-for-legal repository records the response date in a California unlawful detainer (UD) case. The student enters a date 30 calendar days after service with this command:

```
/legal-clinic:deadlines --add
```

The plugin's California plausibility bands, which are rough ranges for common deadlines, put a UD response after AB 2347 at about 10-14 calendar days after service. Thirty days falls outside that range, so the flow flags the date for re-check. The skill does not compute a corrected date; it exists to catch gross arithmetic errors in the student's own work, and the recomputation belongs to the student.

The UD row says the deadline is computed in court days per Code of Civil Procedure (CCP) § 1167 and § 12a, and that it should be confirmed against the current rule. Computation-of-time rules apply to every entry in the bands. In California courts these are CCP § 12, which excludes the first day and includes the last; § 12a, which extends a deadline falling on a weekend or holiday to the next court day; and § 1010.6 / § 1013, which cover service-method extensions for mail, fax and electronic service.

The student should not rely on those citations unchecked. Each one in the band file is `[model knowledge — verify]` unless the supervisor has swapped in a connector-retrieved or user-provided source.

Should the case reach judgment, a second UD row becomes relevant. A post-judgment motion to stay has a band of about 5 calendar days, with CCP § 918 and local rules cited and a note that these are emergency timelines.